**Q: Getting nervous about a cast. Do I write `anthropic.Model("claude-opus-5-6")` in Go, or will the bare literal compile?**

The bare literal compiles. In the Claude API Go SDK, `anthropic.Model` is an alias for `string`, which means the two names refer to the same type and no conversion is needed. Write the model's id directly in the `Model` field of `anthropic.MessageNewParams`, the struct that holds a request's parameters:

```go
params := anthropic.MessageNewParams{
    Model:     "claude-opus-5-6",
    MaxTokens: 16000,
    Messages: []anthropic.MessageParam{
        anthropic.NewUserMessage(anthropic.NewTextBlock("Suggest a name for a sailboat.")),
    },
}
```

Here `"claude-opus-5-6"` is the id of Claude Opus 5.6. Switching to another model is an edit to that one string, for example to `"claude-sonnet-5-6"`. The string id works for every model on every version of the Go SDK.